**Q: Google Cloud KMS key won't verify for Claude CMEK. What do I check?**

Verification of customer-managed encryption keys (CMEK) on Google Cloud KMS has three causes to rule out:

- **Organization label:** the key needs this label, carrying your Anthropic organization ID in lowercase.
- **Domain restricted sharing:** this organization policy blocks the grant to Anthropic's service account, and you fix it by adding an exception.
- **Key version state:** the primary version must be enabled, so a disabled or destroyed one fails.

This command lets you inspect the grant:

```bash
gcloud kms keys get-iam-policy <your-key-name> \
  --project=<your-project-id> \
  --location=<region> \
  --keyring=<your-keyring-name>
```